`/usage`, typed in the prompt box of the Claude Code VS Code extension, reports this session's cost and token usage when your sign-in has no plan limits. An API key is one such sign-in. A third-party provider is another, meaning Amazon Bedrock, Google Cloud's Agent Platform, or Microsoft Foundry. The figures cover the current session. With a claude.ai subscription, the same dialog shows plan limit bars instead.